**Telling failures and prompts apart by ear in Claude Code**

A failed API request and a failed tool sound different in Claude Code's screen reader mode, the plain-text interface for screen readers. The request failure, a conversation error, is labeled `error:`, while the tool failure is labeled `tool error:`. A switch to a fallback model is a warning and arrives under `warning:`. When a permission prompt needs your answer, you hear `Permission Required:`. Costs are announced at exit rather than per turn, in a summary labeled `Cost:`, provided your account shows costs.